**When uploading with the Anthropic Ruby SDK, how do I set the filename and content type myself?**

Wrap the file's contents in `Anthropic::FilePart`, a class that carries the data together with a `filename` and a `content_type`. Then hand that object to `anthropic.files.upload` as the `file:` argument:

```ruby
anthropic = Anthropic::Client.new
file = Anthropic::FilePart.new(
  File.read("/path/to/file"),
  filename: "/path/to/file",
  content_type: "..."
)
file_metadata = anthropic.files.upload(file: file)
puts(file_metadata.id)
```

Replace `"..."` with your content type. This wrapper is the way to control the file name, the content type, or both. If you don't need that control, the upload also accepts plain contents, a `StringIO`, or a `Pathname`.